Feed-consumption pattern selection for Anthropic's Compliance API Activity Feed comes down to the pipeline's design. Window polling, which queries ranges bounded by `created_at.gte` and `created_at.lt`, suits a pipeline on a fixed schedule with stateless workers that can tolerate replayed or overlapping windows. Cursor-driven incremental reads, which pass a cursor from one response on the next request, suit a pipeline that wants the lowest ingestion latency, wants to avoid re-reading pages it already drained, and has durable storage for the cursor between runs.